**`platform_workspace_rate_limit_updated`**

Despite its name, the Claude Compliance API activity type `platform_workspace_rate_limit_updated` covers the creation of a workspace rate limit as well as an update to one. The `PlatformWorkspaceRateLimitUpdated` object returned by `GET /v1/compliance/activities` carries a `limiter_type` string, a `model_group` string for the model group that the limit applies to, a numeric `value` holding the new rate limit value, and a `workspace_id` string.